**Q: I submitted my Claude skill to our organization's library and it's waiting for a reviewer. Is it locked in the meantime? How will I find out what was decided?**

It isn't locked. On Team and Enterprise plans, when your organization requires review before a skill is published, you can keep using and editing your copy while you wait. You can also withdraw the submission.

The skill displays its status, which is one of three: pending, changes requested, or published. A "changes requested" status comes with the reviewer's note. When the skill is approved, you get an email.